**Q: My state has its own math standards. Will the `k12-lesson-differentiation` skill use them, or does it default to CCSS?**

The skill is written to use your state's standard when it can. For math, Anthropic's `k12-lesson-differentiation` skill resolves the standard through the Learning Commons Knowledge Graph tool `find_standard_statement` with `academicSubject="Mathematics"`. When the state is known from the state detection in the skill's Step 0, it also passes `jurisdiction="<state>"`. If the Knowledge Graph then returns a state-specific standard, that standard's code and text are used verbatim.

The CCSS (Common Core State Standards) fallback chain, found in R3 of the skill's math.md file, is reserved for one case: the teacher's state is not known and can't be inferred.